Survey numbers can mislead when few people respond, when totals hide differences between user segments, or when a small sample shows a small gap. Five checks address how to read them: response rate (low rates may introduce bias), the distribution of responses, segmentation, statistical significance, and comparison with industry benchmarks or earlier surveys. Together they make up the quantitative survey analysis in synthesize-research, a skill in Anthropic's product-management plugin within the anthropics/knowledge-work-plugins repository.